Activity Feed recording and local session transcript capture both restart when Anthropic's Compliance API is turned back on, and both restart from that moment only. The Activity Feed holds an organization's activity events; local session transcript capture applies to Claude Enterprise organizations. Neither one fills in the interval when the Compliance API was off, because activity and transcripts that weren't captured then can't be recovered. Events that the Activity Feed recorded before the switch-off are still there, as turning the API off doesn't delete them.